**Network needs of artifacts and Claude in Chrome in Claude Code**

When Claude opens an artifact, the Claude Code CLI downloads its files from a host matching `*.frame.claudeusercontent.com`. Accounts without the Artifact tool available don't need that allowlist entry. Accounts that have the tool can drop the entry by switching the tool off, with `"enableArtifact": false` in settings or `CLAUDE_CODE_DISABLE_ARTIFACT=1` in the environment. The Claude in Chrome extension has a separate dependency, a WebSocket bridge hosted at `bridge.claudeusercontent.com`.

```bash
export CLAUDE_CODE_DISABLE_ARTIFACT=1
```